"Introduction to agent skills" on Claude Academy begins with your first SKILL.md, the file in which a Claude Code skill is written, and ends with a full skills-based workflow. That workflow keeps Claude consistent, context-efficient, and aligned with your team's standards. A skill is guidance that Claude Code reads automatically when a request matches.